**Q: Full set of invite operations in Anthropic's Python SDK? Send, view, cancel. Claude Console org.**

The Admin API's invite calls sit under `client.organization.invites`:

```python
import anthropic

client = anthropic.Anthropic()

invite = client.organization.invites.create(email="user@example.com", role="developer")

for item in client.organization.invites.list(limit=10):
    print(f"{item.id}: {item.email} ({item.status})")

deleted = client.organization.invites.delete("invite_015gWxHNr6h6TdRPZTmuCGnn")
print(deleted.id)
```

`create` sends an invite to an email address with a role. `list` shows pending, accepted, and expired invites. `delete` takes an `invite_...` ID and returns an object with its `id`.

Check your credential before calling `create`. Inviting a member is a sensitive action, and by default a Claude Console organization accepts only an access token with the `org:admin` scope for it. Set that token in `ANTHROPIC_AUTH_TOKEN` and unset `ANTHROPIC_API_KEY`, which would otherwise be sent instead.